The 1M token context window beta, enabled with `context-1m-2025-08-07`, was retired for Claude Sonnet 4.5 and Claude Sonnet 4 on April 30, 2026. After retirement, the header had no effect on those two models, and any request beyond the standard 200k-token context window returned an error. Anthropic directed developers to Claude Sonnet 4.6 or Claude Opus 4.6, both of which include the 1M window at standard pricing without a beta header.